**Why MCP Server Cards shipped without primitives**

SEP-2127, the proposal created on 2026-01-21 for MCP Server Cards (static HTTP metadata documents describing remote Model Context Protocol servers), chose not to wait for primitives, meaning tools, resources and prompts. Its reasoning was that discovery is valuable on its own. Knowing that a server exists, where to connect, and which transports and protocol versions it supports lets an end user or IDE install and configure the server and lets a registry index it. None of that depends on an advance tool list. The proposal is Final and kept as a historical record.